**Q: If I move my MCP server from stdio to HTTP, will my messages start meaning something different?**

No. Under the Model Context Protocol (MCP) specification, revision 2026-07-28, a transport is a binding, and a binding has a narrow job. It defines three things: how messages are framed and delivered, how request metadata is carried, and how cancellation and termination are signaled. What a message means is outside its scope. The protocol semantics and the message patterns are part of the core protocol, so they are identical whether you run over stdio, Streamable HTTP or another binding. Switching changes the delivery mechanics, such as how a client cancels a request, while the meaning of each exchange stays the same.